Halfway through a provisioning run, Dmitri's script timed out while setting up Claude Tag for a university's research group. His usual retry loop would send the same request again at once, and he wants to know whether that is safe.

It can produce a duplicate. The request was Create Bundle in Anthropic's beta organization API, which makes a Bundle, a named Claude Tag configuration. Two Bundles can have the same `display_name`, so sending the request again creates a second Bundle. After a timeout or a 5xx error, he should wait briefly, then list the Bundles before sending the request again:

```
GET /v1/organizations/claude_tag/bundles
POST /v1/organizations/claude_tag/bundles
```

If the list already shows the Bundle he meant to create, he skips the second call.